A hardware store owner is about to let an AI assistant help draft her reorders, and she first wants to know which buying mistakes it has been told to avoid. For the inventory-planner skill in Anthropic's small-business plugin, the answer is in `reference/gotchas.md`, in the GitHub repository anthropics/knowledge-work-plugins.

That file lists nine mistakes, each with a reason, a bad example and a good example: counting a stockout as zero demand, ordering into a one-week spike, reordering an item with no sales, forgetting stock already on order, using an undated stock count, inventing seasonality from partial history, measuring sales per product instead of per variant, reporting units without dollars, and quietly accepting a vendor substitution.

The file calls inventory errors "slow and expensive" because they show up as a missed sale or as a shelf nobody touches for two years.